**Questions and answers on what tinyshop must leave intact**

These answers come from `RULES.md` in tinyshop, the sample shop service stored at `managed_agents/example_data/pr_review/tinyshop` in Anthropic's claude-cookbooks repository.

*What remains after a transaction fails?* Every table is as it was before, because work inside `Store.transaction()` either completes entirely or leaves nothing behind. Only the metrics counters are exempt.

*Can stock go negative?* No. Stock never falls below zero, and cancelling an order gives back what that order had reserved.

*Does a saved store behave differently once loaded?* It must not. Saving the store and loading it gives the same shop, and whatever worked before works after.

*What happens to a malformed row in an import?* None of the row is taken. The import reports its line number and the reason, and moves on to the rest. Too few fields or too many fields both make a row bad.

*Does one unknown order id spoil a shipping batch?* No. The batch does not fail, and the id is reported.

*Does the web page start from different data each run?* No. Running `python -m tinyshop.web --port 8000` serves a single page on 127.0.0.1 with identical demo data every time. That page calls the API as JSON and identifies the signed-in person through the `X-User` header.

*What does the page keep after a refused action?* It keeps the same person, order and page of orders, and it shows the reason for the refusal.

*How does the page handle input?* An amount that a person types is read to the cent or refused before anything is sent. A second click does nothing while the first is still on its way. Each control carries a label that a screen reader reads out.